When a new agent or a new MCP server scope joins a self-hosted Claude Managed Agents deployment whose grants Keycloak accepts, the realm does not have to be set up again. Only the steps for adding a scope or adding an agent are run again, and that job belongs to the Keycloak administrator. Throughout both the first realm setup and these later additions, settings that the steps leave alone keep their default values.